Some steps in a travel agency's booking automation are a single click, while others span several screens. The agency's programmer does not want to guess a fixed allowance of reasoning that fits both. Adaptive thinking addresses this. Anthropic's May 13, 2026 article on computer and browser use, written for the Claude 4.6 family and Claude Opus 4.7, describes it as a setting that lets Claude dynamically determine when and how much to use extended thinking, based on each request's complexity, instead of a manually set thinking token budget. In computer use, Claude can then think through what is on screen, plan multi-step interactions, and self-correct before committing to a click or keystroke. The article's Claude Sonnet 4.6 example passes these arguments to `client.beta.messages.create`:

```python
thinking={"type": "adaptive"},
output_config={"effort": "medium"},
```